**Reading Claude's comments on a GitHub pull request**

To see why Claude flagged a line and how it confirmed the problem, a developer expands the collapsible extended reasoning section inside the inline comment. The comments have already had duplicates removed and been ranked by severity. A clean pull request still gets a reply, in the form of a brief confirmation comment from Claude. Output of this kind comes from Code Review for Claude Code, which Team and Enterprise organizations can use unless zero data retention is enabled.